An IT administrator at a regional hospital drafts an announcement: "Our health data agreement with Anthropic is in place, so use any Claude feature you can see with patient information." A colleague asks whether being visible really means being allowed.

The announcement is wrong. Enabling HIPAA on a Claude Enterprise plan doesn't bring every feature under the Business Associate Agreement (BAA). Each feature lands in one of three categories:

- Covered by the BAA
- Available but not covered
- Disabled

The middle category is the trap, because staff can use those features even though the BAA doesn't extend to them. Protected health information (PHI) should only be processed through covered features. The administrator needs to learn each feature's category and configure the workspace accordingly. The Implementation Guide for HIPAA Entities on the Anthropic Trust Center lists every feature's status.